Last week Leila, a paralegal signed in through her firm's Claude organization, asked Claude to explain a confusing lesson passage in Claude Academy. The answer was good. Today she scrolls through her chats in Claude and can't find it, and Claude shows no memory of the exchange.

Nothing is broken. Questions that members ask Claude in Claude Academy, through the features controlled by the organization's "Claude in Academy" setting, aren't saved to chat history in Academy or in Claude. The same holds for the answers. They also aren't added to memory and aren't used to train models.

This doesn't mean that they vanish immediately: questions and answers are retained under the organization's existing data retention settings. Since they won't appear in her chat history, Leila should copy a useful explanation into her own notes when she gets it.